A crossword publisher's editor keeps a spreadsheet of every puzzle draft uploaded for Claude to check, and it has drifted out of date. The site's Ruby developer would like an admin page that shows the uploads, gives details on one of them and removes old ones.

The Claude Files API has a method for each job. Besides `upload` and `download`, `client.files` in the Anthropic Ruby SDK offers three more:

- `list` lists files, and it works with `auto_paging_each` for going through the results across pages.
- `retrieve_metadata` fetches a file's metadata.
- `delete` removes a file.

The admin page can build its table from `list`, call `retrieve_metadata` for the detail view and connect its remove button to `delete`. All of these live on `client.files`, which needs SDK 1.64.0 or later and no beta header.